**Q: I've got a crash that shows up maybe some of the time, not always. What should I tell Claude Code about it beyond "it crashes"?**

Give Claude Code three pieces of information when you ask it to fix a bug. Tell Claude the command that reproduces the issue and produces a stack trace, such as `npm test` if that is where the error appears. Mention any steps needed to reproduce the error. Then say whether the error is intermittent or consistent.

Yours is intermittent, so state that directly. A report in Claude Code could read:

```text
I'm seeing an error when I run npm test. It's intermittent.
```

Add your reproduction steps to that message, then ask Claude to suggest a few ways to fix the problem.